**Q: The evals for the Claude summarization cookbook run on Promptfoo, right? Where do I find the steps?**

Right. In the GitHub repository anthropics/claude-cookbooks, the evaluation scripts that go with the "Summarization with Claude" guide use Promptfoo, and they sit in the `evaluation/` folder of the `capabilities/summarization` directory. The instructions for the evaluation are in `evaluation/README.md`, a path relative to that directory, so from the repository root the file is `capabilities/summarization/evaluation/README.md`. The guide's own README points readers there with the line "For evaluation instructions, see `evaluation/README.md`."